`ANTHROPIC_API_KEY` is the environment variable that Anthropic's SDK and the `ant` CLI read when calling the user management endpoints of the Admin API for a Claude Enterprise organization. Put your Admin API key in it. Both tools then attach the key and the `anthropic-version` header to each call, which satisfies the rule that every Admin API request must carry `anthropic-version`.

```python
client = anthropic.Anthropic()
```

In this Python SDK line, no key is passed as an argument, because the client takes it from the variable.